Fix bugs is a Claude Tag use case in which a bug reported in a Slack channel comes back as a draft pull request. It needs GitHub. Claude Tag begins with no access of its own to external systems, so repositories are granted to the Claude GitHub App after launch. While working, Claude holds the code in an ephemeral sandbox rather than on the reporter's computer. Team and Enterprise plans include Claude Tag.